# Code review: a file metadata check for Claude Platform on AWS

A pull request adds a bash script that calls the Files API's Get File Metadata endpoint, `GET /v1/files/{file_id}`, on Claude Platform on AWS:

```bash
body=$(curl -s https://aws-external-anthropic.$AWS_REGION.api.aws/v1/files/$FILE_ID \
    -H 'anthropic-version: 2026-10-21' \
    -H "Authorization: Bearer $ANTHROPIC_API_KEY")
code=$(echo "$body" | jq -r '.error_code')
```

**Authentication.** The host is right, but the bearer header was carried over from a call to `api.anthropic.com`. On Claude Platform on AWS the request is signed with AWS SigV4 under the service name `aws-external-anthropic`, using the access key pair and the session token.

**Headers.** The endpoint defines two optional string headers, `anthropic-version` and `anthropic-workspace-id`. The draft sends only the first, while Anthropic's AWS command sends both, so please add the workspace header.

**Error lookup.** `.error_code` reads the top level of the body. The specific code is nested at `error.details.error_code`.

**Coverage.** The endpoint lists four codes, each with HTTP status 400: `claude_code_key_creator_not_member`, `cmek_key_disabled`, `cmek_key_network_blocked` and `organization_on_hold`. The general HTTP errors that any method can return are possible too. The check below recognizes only the four named codes, so other failures still need handling of their own.

Suggested revision:

```bash
body=$(curl -s https://aws-external-anthropic.$AWS_REGION.api.aws/v1/files/$FILE_ID \
    -H 'anthropic-version: 2026-10-21' \
    --aws-sigv4 "aws:amz:$AWS_REGION:aws-external-anthropic" \
    --user "$AWS_ACCESS_KEY_ID:$AWS_SECRET_ACCESS_KEY" \
    -H "x-amz-security-token: $AWS_SESSION_TOKEN" \
    -H "anthropic-workspace-id: $ANTHROPIC_AWS_WORKSPACE_ID")
code=$(echo "$body" | jq -r '.error.details.error_code')

case "$code" in
  claude_code_key_creator_not_member|cmek_key_disabled|cmek_key_network_blocked|organization_on_hold)
    echo "Get File Metadata failed: $code" ;;
  *)
    echo "$body" ;;
esac
```